**Dropped streams: no retry unless you ask**

A dropped stream is one that ends partway through a response. For Claude message threads (beta), the SDK thread helper holds on to the finished blocks and whatever text arrived, and it makes no retry of its own. Whatever turn comes next is sent as a new create request with the full conversation. If you'd rather repeat the interrupted turn, call the send method with no messages: `send()`, or `Send()` in Go and C#, or `send_message()` in Ruby.